**Is the MCP Registry codebase meant for self-hosting?**

*The plan at my company is to clone the MCP Registry repo and run it as our enterprise catalog of Model Context Protocol servers. I figured it's the supported reference implementation. Any catch?*

That assumption is mistaken. The codebase in the modelcontextprotocol/registry repository supports only the official hosted instance at `registry.modelcontextprotocol.io`, and it is not intended for external deployments. The MCP Registry Working Group makes no commitment to deliver an enterprise-ready or reusable registry implementation, and its charter lists any such commitment as out of scope. The piece that does address private registries is the Registry API Specification, an OpenAPI spec defining how any registry, official or private, exposes server metadata.